A student building a study-timer app wants the time shown as hours, minutes and seconds. His Python function `get_current_datetime` accepts a format, and he wonders how a user's plain-language request ends up as the argument his function needs.

Tool use in Claude's Messages API handles this, and a worked example in the Claude Academy course on Claude with Google Cloud's Vertex AI shows how. The request passes `tools=[get_current_datetime_schema]`, the JSON schema describing the function, along with the user message "What is the exact time, formatted as HH:MM:SS?". The assistant message in that example contains a ToolUse block, the part of a response that tells code which tool to call and with what parameters. It names `get_current_datetime` and sets the input `date_format` to `"%H:%M:%S"`.

The student's code reads that input from the block and runs his function with it.